A coding assistant for an SDK vendor is meant to read the vendor's sites. The developer allowed `docs.example.com` and `www.example.com`, and now fetches of `api.example.com` and `example.com` come back as errors naming `url_not_allowed`.

In Claude Managed Agents, a domain in `allowed_domains` or `blocked_domains` covers itself and its subdomains, and coverage runs only downward. `example.com` covers `docs.example.com`. The entry `docs.example.com` covers neither its parent `example.com` nor its sibling `api.example.com`. The `www.` prefix is an ordinary subdomain, so `www.example.com` leaves out the bare domain.

Listing the bare domain covers all four hosts with one entry in the `configs` array of `agent_toolset_20260401`:

```json
{ "type": "web_fetch", "name": "web_fetch", "enabled": true, "allowed_domains": ["example.com"] }
```

The same rule holds for `web_search`, which carries its own list.